A pipe can't be rewound, and that limitation explains why some Claude API uploads from Ruby are never attempted a second time. The Anthropic Ruby SDK normally retries certain errors, such as connection failures and 5xx responses, up to two times. It disables those retries when it can't tell whether the upload's input is a file or a pipe, which is the case whenever the file parameter is a raw `IO` descriptor.